**What stops Curative's negotiating agent from leaking its internal limits to the other side?**

A judge agent checks the outgoing messages. As Anthropic's November 10, 2026 article on the health insurer explains, the judge runs on Claude Haiku and reads every communication from Gwen, Curative's provider-contracting agent, before it is sent. When the judge blocks a message, the message comes back with the reason, so Gwen can rewrite it and try again.

The check was a response to a real failure. Curative added the judge after Gwen copied providers on internal notes about how high it could go.